**Conversation: two engineers pick a model for a live chat triage step**

**Priya:** Users wait on this step. Which Claude model answers soonest?

**Tom:** In the current lineup, Claude Haiku 5.5 is rated Fastest. Claude Sonnet 5.6 is Fast, and both Claude Opus 5.6 and Claude Fable 5.2 are Moderate.

**Priya:** So that rating settles our response time?

**Tom:** It's only comparative. The latency we see will depend on prompt length, output length, and thinking effort.

**Priya:** Explain the effort part.

**Tom:** Claude Haiku 5.5 supports adaptive thinking, where the model decides how much to think and the effort parameter steers it. On the Claude API its default is `medium`. That differs from extended thinking, the manual `budget_tokens` mode on earlier models.

**Priya:** And if we escalate hard cases to a larger model?

**Tom:** Adaptive thinking is always on for Claude Sonnet 5.6, Claude Opus 5.6, and Claude Fable 5.2. The first two also default to `medium` on the Claude API. Claude Fable 5.2 defaults to `high`.

**Priya:** What's the price gap?

**Tom:** Base input and output per million tokens are $2 / $10 for Claude Sonnet 5.6, $4 / $20 for Claude Opus 5.6, and $8 / $40 for Claude Fable 5.2. Claude Haiku 5.5 is cheapest, from $0.10 / $0.50. All four offer a 1M token context window and 128K max output.

**Priya:** Our partner wants to replay our transcripts from their own account.

**Tom:** Then check the account relationship. Thinking blocks from Claude Haiku 5.5 work only in the producing account or one linked to it.